**The portal won't save a client secret**

Hannah took over a published Claude connector for a podcast-hosting service. She enters a client secret in the developer portal and can't save it, and request header values won't save either.

One cause is that Anthropic already holds an OAuth client for one of the listing's URLs. On a published listing, that blocks saving a client secret or request header values until Anthropic removes its client or checks the listing again. On a listing that isn't published yet, the values can be saved, but the listing can't go live until Anthropic checks it.

In both cases the step is the same: email `directory@anthropic.com` with the listing's name and its exact server URLs. Hannah keeps the secret itself out of the email.